After inheriting a pet-boarding company's booking helper, a contractor finds that part of it was written against an earlier Claude API and part against an early preview form of Anthropic's agent product. She is weighing whether to patch it in place or start over from a blank file.

A third route exists. Claude Managed Agents has a GA (generally available) version, and there are migration paths to it from both starting points: earlier APIs and preview shapes. She sorts the inherited code by origin, noting which calls use an earlier API and which use a preview shape, and then follows the matching migration path for each group. The target in both cases is GA Claude Managed Agents.